**My code parses the 401 message from Anthropic's Workload Identity Federation exchange to tell an expired JWT from a claim mismatch. It only ever sees "Authentication failed". How do I get the specific message?**

There isn't one in the response. When `POST /v1/oauth/token` denies an assertion (the JWT from your identity provider), it always returns `401` `authentication_error` with the fixed text `Authentication failed`. An expired token, a wrong issuer, an unknown signing key, and unmatched claims all look identical to the caller.

The opacity is deliberate. If errors differed by check, a caller could use them to probe how a federation rule is configured. Drop the message-parsing branch, since it has nothing to distinguish. To learn which check failed, look up the attempt in the authentication history in the Claude Console.